**Before I publish charts that Claude rendered with code execution: would the embedded credential reveal my company name or my prompt?**

It reveals neither. The C2PA Content Credential on supported media files that Claude produces in the code execution sandbox on the Claude API is a cryptographically signed manifest stored in the file's metadata. Nothing about you, your organization, or your request is recorded in it.

Someone who inspects the manifest finds Anthropic named as the issuer, a timestamp, and this action description:

> "Claude provided this file at the request of a user and may have created or modified the file contents."

The wording refers only to "a user," without identifying one, and it says that Claude *may have* created or modified the contents.